**Q: Where do organization members live in Anthropic's Python SDK? I typed `client.organization.members` out of habit.**

The Claude Admin API's member calls sit under `client.organization.users`. Three methods handle the job: `list` returns members with `id`, `email` and `role`, `update` sets an organization role, and `remove` takes the member out and returns an object with its `id`.

```python
client = anthropic.Anthropic()

for user in client.organization.users.list(limit=10):
    print(f"{user.id}: {user.email} ({user.role})")

client.organization.users.update("user_01WxYzAbCdEfGhJkMnPqRsTu", role="developer")

removed_user = client.organization.users.remove("user_01WxYzAbCdEfGhJkMnPqRsTu")
print(f"id: {removed_user.id}")
```

In a Claude Console organization, send `update` and `remove` with an access token in `ANTHROPIC_AUTH_TOKEN` and with `ANTHROPIC_API_KEY` unset, because the SDK sends the API key when both are set. Claude Enterprise organizations use the User management samples.